**Which kind of compaction works in a thread?**

Compaction can be requested on demand or triggered at a token threshold. Only one form of the threshold variety is accepted by message threads, the beta feature that halts conversation resending, and that holds on the Claude API, Claude Platform on AWS, and Claude in Microsoft Foundry. An agent that depends on on-demand compaction, or on most kinds of context editing, will find those unsupported in a thread.